**Repeated background service failures on macOS while Claude Code updated itself through npm**

Before Claude Code v2.1.257, a Mac with an npm installation could not start the background service that hosts background sessions while an npm self-update was installing. Each start attempted during that install window failed, because the service ran npm's placeholder in place of the binary being replaced. The line quoted in those failures was `Error: claude native binary not installed.`